**Keeping credentials on the device and skipping token management**

Credentials can remain securely on each user's device, with no tokens to manage, while Claude Desktop works with systems that require a login. This is possible when the Model Context Protocol (MCP) server runs on the user's own machine and automatically picks up the single sign-on (SSO) and browser sessions already in place. Desktop extensions, Claude Desktop's installable packages for local MCP servers, authenticate in this way.